A law clinic using Anthropic's legal-clinic plugin may find that `/draft` applies state defaults instead of local formatting, that `/client-letter` produces generic templates rather than the clinic's own voice, and that `/ramp` onboarding teaches commands without the clinic's particular procedures. These are the stated effects of a professor sharing fewer than ten documents during the one-time setup. Nothing stops the plugin from working in that case. The setup skill, `/legal-clinic:cold-start-interview`, marks such a practice profile with the flag LIMITED DATA.